**Q: For consistent logs, I'd like every tool result in our service to carry an explicit `status`, even for ordinary synchronous tools. What are the catches?**

**A:** In regular requests to the Claude Messages API, the first `tool_result` of any tool that your application runs can carry `status: "completed"` or `status: "failed"`. Such a call isn't async and doesn't need the wait tool (`wait_20261101`), which is required only when `messages` contain a running result or a late result.

The main catch is batch processing. There, a `tool_result` block can't include a `status` field at all, whether the value is `completed`, `failed` or `running`, so code that builds batch requests must leave it out. In addition, a block with `status` can't also have `is_error`, and a `failed` result needs non-empty text `content`.